Dev runs a neighborhood newsletter and wants a short explainer on rooftop solar power. He types to Claude the way he would talk over a fence: "I need to know about those things people put on their roofs that use sun - those solar panel things, I think they're called."

Anthropic's "Building with the Claude API" course uses this very request as its example of a vague prompt. It circles around the topic and never says what Claude should produce. The better version is a clear prompt, meaning one in simple language that states exactly what is wanted and leads with the task:

```
Write three paragraphs about how solar panels work.
```

In one sentence, Dev has named the action (write), the length (three paragraphs) and the subject (how solar panels work), so Claude is not left to guess.